The task budgets beta (header `task-budgets-2026-03-13`), which sets an advisory token allowance for an agentic loop, works with these models:

- Opus: claude-opus-5-6, claude-opus-5-5, claude-opus-5, claude-opus-4-8, claude-opus-4-7
- Sonnet: claude-sonnet-5-6, claude-sonnet-5-5
- Haiku: claude-haiku-5-5
- Fable: claude-fable-5-2, claude-fable-5-1, claude-fable-5
- Mythos: claude-mythos-5-2, claude-mythos-5-1, claude-mythos-5, claude-mythos-preview

It is offered in beta on the Claude API, Claude Platform on AWS, Microsoft Foundry, and Claude Models on Google Cloud in both its Anthropic managed and Google managed forms.